**"Proposed, awaiting approval" in a morning report**

The label "proposed, awaiting approval" marks part-number normalizations, such as `4471B` → `PN-4471-B`, that no one has yet agreed to. It appears when the morning production report was built without a person present to answer. In that case the output-against-plan table still shows its variances as provisional, as it would in an attended run before approval, and the mappings it rests on are listed under that label. The behavior is specified for unattended runs in the Claude for Manufacturing plugin's `daily-production-report` skill.